Each user profile on the Claude API receives its ID from Anthropic at creation. The ID is opaque: none of the details that you provide when creating the profile are held in it. A profile represents one end customer, a customer who uses Claude through your product or platform, and you send the profile's ID with every request that you make for that end customer, not only the first.